A blank is not a competing number. If one alternatives platform reports a field for a fund and another omits it or sends it back empty, nothing is in dispute, and the brief credits the platform that supplied it with wording such as "vintage year per Addepar". Rounding gets similar care: should a net asset value (NAV) match across platforms only because one of them rounded it, both versions are displayed as given while the unrounded value is the one used. Both rules are part of alts-brief, a skill in Anthropic's Claude for Financial Advisors plugin.